**AI Fluency Index: iteration and evaluating Claude's outputs**

Anthropic's AI Fluency Index (February 2026) found that the link between iteration and fluency was especially pronounced for behaviors that evaluate Claude's outputs. Iteration and refinement means building on previous exchanges instead of accepting the first response. Claude.ai conversations with it were 5.6x more likely to involve users questioning Claude's reasoning, at 17.9% versus 3.2%. They were also 4x more likely to see users identify missing context, at 22.8% versus 5.7%.